`eager_input_streaming` has two values, and each picks a streaming mode for the input of one Claude API tool. With `true`, fine-grained input streaming is enabled; with `false`, the tool stays on standard buffered streaming.

```json
"eager_input_streaming": true
```

Only user-defined tools take this property. Tools that Anthropic provides, whether server tools such as web search or client tools such as bash and the text editor, don't accept it.